An online travel agency runs its booking backend in three regions, and its assistant needs only one working endpoint. Today it probes all three, with a model round trip after each probe.

Programmatic tool calling on the Claude API fits here. Claude writes code that calls your tools inside a code execution container, and that code can quit once its success criterion is met. The feature needs the code execution tool at version `code_execution_20260120` or later. Claude could write this Python:

```python
endpoints = ["us-east", "eu-west", "apac"]
for endpoint in endpoints:
    status = await check_health({"endpoint": endpoint})
    if status == "healthy":
        print(f"Found healthy endpoint: {endpoint}")
        break
```

If `us-east` answers `"healthy"`, the `break` ends the loop, and `check_health` is never called for `eu-west` or `apac`.